**Q: The calculator in the Claude Cookbook tool evaluation notebook strips builtins before calling `eval`. Good enough to ship?**

No. The Python "Tool evaluation" notebook (September 10, 2025) uses that pattern for demonstration only. Its `calculator(expression: str) -> str` function evaluates the input this way:

```python
# Note: eval with restricted builtins is used here for demonstration.
# In production, use a safer alternative like a math expression parser.
result = eval(expression, {"__builtins__": {}}, {})  # noqa: S307
```

Passing `{"__builtins__": {}}` restricts the built-in functions that the expression can reach, which is why calls such as `round()` and `int()` were unavailable to the agent in the notebook's sample run. The restriction comes with an explicit warning all the same: production code should replace `eval` with a safer alternative, such as a math expression parser.